In Step 4 of the portfolio-rebalance-review skill, from Anthropic's Claude for Financial Advisors plugin, Claude is told to check RMD (required minimum distribution) status before an IRA sell appears in the draft rebalance plan. The plan must not create a distribution shortfall. When a sale is needed, the skill prefers using an already-required RMD as the funding source over an unrelated one.